An application that turns thinking off for simple requests could not keep that habit on Claude Fable 5 or Claude Mythos 5 when they were released on June 9, 2026. Sending `thinking: {"type": "disabled"}` was unsupported on both models. They had exactly one thinking mode, which stayed on for every request, and that mode was adaptive thinking.